**New to this. Apart from the models themselves, what comes back when I ask the Claude API for its model list?**

A `GET /v1/models` request (List Models) returns the models in an array called `data`, and next to it three top-level fields for moving between pages of results. `first_id` and `last_id` are each a string or null, and `has_more` is a boolean. With the model entries left out, the shape looks like this:

```json
{
  "data": [],
  "first_id": "first_id",
  "has_more": true,
  "last_id": "last_id"
}
```

The two IDs are the first and last IDs in `data`, and they serve as cursors for the previous and next page. `has_more` tells you whether further results exist in the direction you requested.